**Q: Why is it so hard for people with chronic illness to work out what triggers their flare-ups, and how does that relate to Juno?**

Anthropic's case study on Juno, a Claude-based health assistant, frames it as a data problem. People with chronic illness often manage several symptoms a day, many correlated with environmental factors, so finding what drives a flare-up means tracking everything. Most people won't keep a manual log. They also tend to be less than fully candid with the professionals meant to help them, leaving out what feels embarrassing or beside the point. As a result, those with the most to gain from pattern detection are often the least likely to produce the data it needs. Juno was built to address that gap.